**Q: A friend said I must switch on web search before asking Claude to plan my vacation, but I can't find the toggle anywhere. Is something broken?**

Probably not. The new Claude experience has no web search toggle, and Claude searches the web when doing so helps. If that is the experience you have, there is nothing to switch on. Where the toggle does exist, your friend is right: enable Web search before asking for a travel itinerary. Web search is what lets Claude find current travel information, reviews and operating hours, which it needs to research and build an accurate itinerary.